An analyst at an insurance enrollment company is asked whether live help on forms is paying off, and she needs to decide what each completed or dropped form should record.

To measure assistance effectiveness, the Form Completion Assistant use case in the partner-built Zoom plugin (Anthropic's knowledge-work-plugins repository) sends a `form_completion` event for Zoom Cobrowse SDK form help through `analytics.track`:

```javascript
const metrics = {
  formType: "loan_application",
  assistanceRequested: true,
  assistanceDuration: 420,
  stepWhereHelpRequested: 2,
  completionRate: 1,
  timeToComplete: 1200,
  fieldsModified: 18,
  validationErrors: 2
};

analytics.track("form_completion", metrics);
```

Both `assistanceDuration` and `timeToComplete` are in seconds. `completionRate` is 1 for a completed form and 0 for an abandoned one. Because `assistanceRequested` is recorded, she can compare forms filled in with and without help, and `stepWhereHelpRequested` shows where customers asked for it.